**Q: What's the difference between "cannot instantiate abstract class" and "incomplete type"? I've hit both this week while building a Zoom Windows SDK app and they blur together for me.**

A: They have separate causes and separate fixes, as laid out in the Zoom plugin's build-errors guide in Anthropic's knowledge-work-plugins repository. "Cannot instantiate abstract class" means a pure virtual method has no implementation in your class. Pure virtual methods are the ones marked `= 0` in the SDK header, so open the header and check for all of them. "Incomplete type" means the compiler has only a forward declaration, such as `class YUVRawDataI420;`, and you need to include the header that holds the full definition. For that particular class, the header is `zoom_sdk_raw_data_def.h`.